**Q: I assumed that when I write to Asana I just send the fields as a flat JSON object at the top level. Is that how it works?**

No. According to the endpoint reference in the asana-api skill of anthropics/claude-tag-plugins, the Asana REST API wraps payloads in an envelope. A write sends its fields inside a `data` object, and it may add an `options` object as a sibling of `data` for `opt_fields` or `opt_pretty`. Responses are wrapped as well: a read returns its result under `data`, and an error comes back as a list under `errors`.

```
Read response:   {"data": ...}
Write body:      {"data": {...}}
Optional sibling in a write body:  {"options": {...}}
Error response:  {"errors": [...]}
```